**Q: Workflows are enabled in my `multiagent` block, yet the Claude Managed Agents agent answered my task without starting one. Bug?**

Probably not. Turning an approach on in the `multiagent` block of the agent's definition makes it available and nothing more. You decide which approaches the agent can use; the agent determines when to use them. To steer it, write into the system prompt when it should use a workflow run, the background execution of a program that runs many agents. For example: "Use a workflow run when a request covers many files that can be checked in parallel." A second control is limiting the agent to agents that you list. Multiagent orchestration is a beta feature.